**Q: When Hebbia's customers have a choice of model, what kinds of work do they pick Claude for?**

They tend to pick it for complex analysis of dense material. Hebbia Product Manager Divya Mehta put it this way in the Claude customer case study: "Users choose Claude for analysis over technical documents, credit agreements, or legal documents, especially when asking nuanced questions requiring detailed and descriptive answers." Her account names two factors. One is the document type: technical, credit or legal. The other is the nature of the question, with Claude favored most when the user asks something nuanced and needs a detailed, descriptive response.